A PHP food-delivery site generates short order-status messages with Claude Haiku 5.5. The developer never asked the model to reason, yet tokens are going somewhere besides the message, and his tight output cap sometimes runs out.

Claude Haiku 5.5 thinks by default, and that thinking counts toward the output limit. The limit is `max_tokens` in the API, `maxTokens` in the PHP and Java SDKs, and `MaxTokens` in C# and Go. It has to leave room for thinking.

He has two ways to get less of it. A lower effort level, the main control over how much this model thinks, reduces it. Sending `thinking: {"type": "disabled"}` turns it off, which is allowed at `high` effort or below and returns a 400 error at `xhigh` or `max`.

```json
{
  "model": "claude-haiku-5-5",
  "thinking": {"type": "disabled"},
  "output_config": {"effort": "low"}
}
```